**Blocking a tool and running a command before Bash in the Claude Code Base Action**

To permit some tools and forbid others in a Claude Code Base Action step, tool names are listed in `allow` and `deny` arrays, for example `["Bash", "Read"]` and `["WebFetch"]`, under the `permissions` key of the inline `settings` JSON. To run a command before a tool executes, a hook of `"type": "command"` is paired with a `matcher` like `"Bash"` and registered as a `PreToolUse` entry under `hooks`:

```json
"hooks": {
  "PreToolUse": [{
    "matcher": "Bash",
    "hooks": [{
      "type": "command",
      "command": "echo Running bash command..."
    }]
  }]
}
```